Picture a support queue where telling one category from another takes specialist knowledge of the product. Deep subject matter expertise like that is one reason to look past Claude Haiku 5.5 (`claude-haiku-5-5`), the fast and cost-effective model suited to simple ticket classification. A large volume of intent categories is a second reason, and a need for complex reasoning is a third. When any of them describes the routing problem, the developer may opt for Claude's larger Sonnet model, weighing cost, accuracy and response time in the decision.